The team behind a homework tutoring app keeps a backup Claude model for times when the primary is unavailable. They want the backup to continue from the reasoning already done on a student's algebra problem, and they assume any Claude model can pick up where another left off.

On the Claude API that depends on the pair. When a `thinking` block is replayed, the model check passes only if the model reading it is the one that produced it, or belongs to a fixed set of other models that read that model's blocks. Claude Fable 5.1, for example, reads thinking from Claude Opus 5 and Claude Fable 5, while those two cannot read blocks from Claude Fable 5.1. The Preserved thinking page lists the pairs under "Which model switches keep the reasoning on the Claude API", and the team can choose a backup from that list.